The Abacum plugin in the Claude marketplace connects Claude to data in Abacum, a business planning platform, and its listing names three uses. Users can track performance against budget, see the variance behind what moved, and compare scenarios. The listing says that all three are done on the same numbers that the user's team plans on.